Telling an agent to "act more freely" is too vague to reduce how often Claude Fable 5.2 asks for approval. An explicit list of routine steps it can take alone is the recommended replacement. Old memory entries like "never retry" also keep shaping behavior until someone deletes them, and a validation rule like "stop and review at the first error" can halt autonomous work unless it is dropped or narrowed. Together these changes reduce piled-up caution. Retain a separate confirmation of your own for anything risky or irreversible.